**One set of proxy settings for every route**

A route to an OAuth authorization server gets no proxy settings of its own in a Claude Enterprise MCP tunnel; it uses the same ones as every MCP server route. Edits made for it should therefore preserve what the other servers rely on and extend the key that is already present. A name like `upstream.tls.ca_file` means `ca_file` inside `tls` inside the outer key. In `config/mcp-proxy.yaml` on Docker Compose, or beneath `gateway.config` in chart values, that outer key is `upstream`.